Someone on a sheet-music app's team drafted a prompt telling the Claude Haiku 4.5 coding agent to "summarize your progress and pass it as the question" whenever it wants expert input. The step is unnecessary.

The expert here is the advisor tool (beta, header `advisor-tool-2026-03-01`), which lets the executor model doing the task consult a higher-intelligence advisor model mid-generation. Anthropic's Haiku coding system prompt block opens by telling the executor what the call involves:

```text
Consult a stronger reviewer who sees your full conversation transcript.

No parameters. When you call advisor(), your entire history (task, every tool call and result) is automatically forwarded. The advisor sees exactly what you've done.
```

Because `advisor()` takes no parameters, there is no question field to fill, and the task with all tool calls and results arrives automatically. The full block replaces the standard timing and advice blocks for predominantly coding workloads; it lowers accuracy on lookup-heavy ones.